`build-mcp-server`, a skill in Anthropic's mcp-server-dev plugin, asks what auth the upstream service behind a Model Context Protocol (MCP) server uses, and it splits the answers in two. A service with no auth or with an API key is described as straightforward. A service using OAuth 2.0 means the developer will need a remote server that supports one of two auth flows, CIMD or DCR, with CIMD preferred. The skill covers the details in its `references/auth.md` file.